**The OAuth setting on the Connectors page**

**OAuth** is a setting on the **Connectors** page of the Enterprise Admin Console, where administrators manage MCP servers for Claude Desktop 3P. For an MCP server that supports OAuth, set it to **Auto-register (dynamic client registration)** or to **Bring your own client**. With either choice, each user signs in to the server through the browser.